**Q: I figured only the newest Fable and Mythos releases, the 5-2 ones, could follow a response schema. We're on `claude-fable-5`. Do we have to move?**

You can stay where you are. Structured outputs, the stable Claude Platform feature in which Claude's response follows a JSON schema sent with the request, are supported on versions 5, 5-1, and 5-2 of both families:

| Version | Fable | Mythos |
|---|---|---|
| 5 | `claude-fable-5` | `claude-mythos-5` |
| 5-1 | `claude-fable-5-1` | `claude-mythos-5-1` |
| 5-2 | `claude-fable-5-2` | `claude-mythos-5-2` |

`claude-mythos-preview` supports the feature as well, which brings the total to seven IDs: three Fable and four Mythos. With the Anthropic Python SDK, keep `model="claude-fable-5"` in your `client.messages.parse` call and pass the schema class as `output_format`.